Every score produced in a binder design run is calculated with the target chain the user supplied, so the domain's sequence and boundaries have to be decided first. The chain to pick is the precise construct that the team would express for an assay. This advice comes from the input list for Binder Gauntlet, the de novo miniprotein binder skill in Anthropic's `anthropics/life-sciences` marketplace, where the target sequence is a required item.